`POST /v1/organizations/claude_code/managed_settings/rbac_groups/{rbac_group_id}` is the Claude API endpoint named Set RBAC Group Claude Code Managed Settings. It acts on a single RBAC Group, the one whose ID appears in the path. If that group has no Claude Code managed settings yet, the call creates them, and if it already has some, the call replaces them. The endpoint belongs to the Claude Code Managed Settings API, which is in beta, is open only to Claude Enterprise organizations, and needs the header `anthropic-beta: ce-claude-code-managed-settings-2026-10-06` on every request.